A payments engineer inherits a backlog of open items and assumes the oldest deserves attention first. She also sees the same failure twice in one week and wonders whether anyone will address the cause.

The full doc that Claude writes under the `handoff` skill in Anthropic's On-Call Kit handles both. Each incident gets three parts: **what happened** (one fresh-reader sentence, with links), **what it means** (pattern or one-off, and any systemic risk), and **what you should do** (nothing, monitor, or an action that is named).

Open items follow, ranked by "will this page you?" and not by age, so her oldest ticket may sit low on the list. Preventable repeats are called out as playbook gaps, with proposed amendments to the reference files. This follows the kit's rule 9: "fix the playbook, not just the incident."